**I figured that with a self-hosted sandbox in Claude Managed Agents, my container becomes the permanent home of the agent's skills and memory. True?**

That's a misreading of `self_hosted`. Anthropic stores the agent's skills and the contents of any memory stores attached to the session. Your sandbox receives copies for that session, and changes the agent makes to memory sync back to Anthropic.

So an agent that updates a memory file while running in your container is editing a session copy that gets uploaded. This matters at shutdown: the Python SDK's `EnvironmentWorker` uploads changed memory files before exiting when its task is cancelled, so cancel the task instead of killing the process.